`BetaPluginMarketplaceValidationReport` is the object returned by Validate Plugin Marketplace Repository, a Plugins API endpoint for Claude Enterprise organizations. Its `type` is `plugin_marketplace_validation_report`. It describes the outcome of validating plugin marketplace content and is a report, not a stored object, so nothing in it can be retrieved afterwards. Its fields include `valid`, `commit_sha`, `ref`, `total_plugin_count`, `manifest_error`, `manifest_error_code`, `plugin_errors` and `plugin_warnings`.